**The Write tool's read-first rule in Claude Code 2.1.228**

The Write tool in Claude Code changed in version 2.1.228. Newer models may now use it to overwrite an existing file that they haven't read in the current session, which brings it in line with the rules of the Edit tool. Older models are not covered by the change, and for them the file must still be read first.